To make a Developer API key available to the Claude SDK and the CLI, put it in the environment, where both look for it on their own. For the shell session you have open, one bash command is enough:

```bash
export ANTHROPIC_API_KEY="sk-ant-..."
```

Substitute the key you copied from the Claude Console for `sk-ant-...`. The variable name that the SDK and the CLI read is `ANTHROPIC_API_KEY`.